`maxTokens`, in camelCase, is the array key for the token limit in the PHP SDK's beta tool runner for the Claude API. Keys follow the named parameters of `toolRunner()`, for reading through `getParams()` and for writing through `setMessagesParams()`. A truncated response is recognized by its `stopReason`. The setter call discards that response so the turn is retried.

```php
use Anthropic\Beta\Messages\BetaStopReason;

foreach ($runner as $message) {
    if ($message->stopReason === BetaStopReason::MAX_TOKENS->value) {
        $current = $runner->getParams()['maxTokens'];
        if ($current >= 8192) {
            break;
        }
        $doubled = min($current * 2, 8192);
        $runner->setMessagesParams(['maxTokens' => $doubled]);
    }
}
```